Priya founded a two-person analytics startup and has never bought cloud software for a business. Browsing a large catalog leaves her unsure what is relevant and what she should do after spotting something promising. She wants guidance while she looks around, in the same place where she is asking questions.

The AWS Marketplace plugin for Claude is described as offering that kind of help. Its listing in the Claude marketplace says users get three things as they explore the AWS Marketplace catalog: contextual suggestions, relevant insights and next-best-action suggestions, meaning proposals for the step to take next. The listing adds that all of this happens within Claude. The next-best-action suggestions speak to Priya's question about what to do after finding a candidate, and she gets them by adding the plugin through "Add to Claude" and exploring the catalog there.